A partner has limited time to check the citations in a draft review of a SaaS agreement and wants to know which to check first.

The saas-msa-review skill, in the commercial-legal plugin of Anthropic's claude-for-legal repository, requires a source tag wherever the review cites a statute, regulation or case:

- `[Westlaw]`, `[statute / regulator site]` or the MCP tool name, for citations retrieved from a legal research connector
- `[web search — verify]` for web-search citations
- `[model knowledge — verify]` for citations recalled from training data
- `[user provided]` for citations from the counterparty draft or house files

The skill says citations tagged `verify` carry higher fabrication risk and should be checked first, so the partner starts with those. It also tells Claude never to strip or collapse the tags.